An infrastructure manager at an insurance company is writing a risk summary before his team launches software that works through tasks on its own. His draft covers only the servers and networks underneath, and he wonders whether that is the whole picture.

According to Anthropic's article "Zero Trust for AI agents," the acceleration that AI brings to attacks "matters twice" for any organization deploying agents, so his draft covers one half. The first exposure is the infrastructure the agents run on, which is open to AI-accelerated offense like the rest of the organization's estate. The second comes from the agents themselves, which introduce autonomy: they interpret goals, select tools, and execute multi-step operations. A summary that follows Anthropic's reasoning would list both, the platform as a target and the agent's own freedom to act.